**Permission removal is not an off switch for Claude agents**

Stripping an identity's Google Cloud permissions might look like a quick way to shut down the agents it launched, but it doesn't work that way. A session that is already running carries on, and so does a scheduled deployment. The cause is how Claude Managed Agents behaves on Claude Models on Google Cloud (Anthropic managed), Anthropic's Claude API accessed via a Google Cloud project: access is verified when the session or deployment gets created, with no repeat check during execution.